**Q: I'm adapting the Claude Cookbook notebook "Multi-agent teams under latency pressure and budgets." Do I have to write a budget explanation into the prompts, like the pressure mode does?**

No. In that Python notebook (published September 18, 2026), only latency pressure touches prompt text. `run_team` picks the suffix like this:

```python
time_matters = TIME_MATTERS if latency_pressure else ""
```

It appends the suffix to the lead's task (`question + time_matters`) and to every helper's task. `TIME_MATTERS` is a single sentence: "Time matters here: do not spend time that can be avoided, and the earlier a correct result is obtained, the better."

A latency budget adds no words. `TeamClock`, the team's shared clock object, already carries the budget, so only the clock line changes, for example to `[elapsed 252s / 600s]`. Passing both options raises an error.